A network administrator at a shipping firm sees Claude Code sessions start normally and then fail to reach anything outside. Connections come back as `502 Bad Gateway`. The firm's outbound proxy demands an authorization header, and she suspects the script that supplies it.

The firm runs Claude Code self-hosted environments, in public beta on Team and Enterprise plans, where runners inside its network execute cloud sessions. For an authenticating egress proxy, the runner gets the header value from whatever is set with `--proxy-authorization-command` or `--proxy-authorization-file`. The runner answers a connection with `502 Bad Gateway` when that command or file fails, times out after 30 seconds, or yields an empty value, and it logs why. The runner's log is therefore the place to read the reason. It has limits: the runner redacts the command's stderr in that log, and it never logs the header value.